**Q: From memory, the NIH-FDA template's sample lifestyle text sets 24 hours for alcohol but leaves the caffeine window blank. Correct?**

Correct. In Section 5.3 of the NIH-FDA Phase 2/3 clinical trial protocol template, included in the clinical-trial-protocol skill in Anthropic's anthropics/healthcare repository, the example text asks participants to abstain from alcohol for 24 hours before the start of each dosing session. For caffeine- or xanthine-containing products, such as coffee, tea, cola drinks and chocolate, it uses the placeholder "[x hours]", which the writer fills in. Both restrictions last until after the final pharmacokinetic (PK) and/or pharmacodynamic sample has been collected. All of this is example text meant to be customized for the trial.